A podcast production tool has Claude Sonnet 5.5 draft show notes by opening the links a guest mentioned. Midway through, the host types "leave out the sponsor segment," and the model treats the request with suspicion. The developer first assumes a bug in message delivery.

The cause is a defense the model was trained to have. Claude Sonnet 5.5 resists indirect prompt injection: malicious instructions that arrive through tool results or other content it reads during a task, such as a fetched page containing planted commands. As a side effect, it sometimes takes a real user message for such an attack.

Placement is what the developer controls. The host's words should arrive as a user turn, in a text block after the last `tool_result` block of the user message, and never inside a `tool_result` block.